**Q: For TOML dates in the code-migration-kit toml port, the agents would just use JavaScript's Date, surely?**

They were told not to. The run1-toml Translation Rulebook in anthropics/code-migration-kit-with-claude-code, which governed the port of Python's toml 0.10.2 to TypeScript, forbids JS `Date` as the data model for two reasons: it is mutable, and its millisecond precision loses information. Python's `datetime`, `date` and `time` values, together with `TomlTz`, map instead to three classes in tz.ts: `TomlDateTime`, `TomlDate` and `TomlTime`. These classes store the components plus the raw offset string, and they produce output through `toISOString()`.